After a merger, a landscaping-software company has an admin with access to two Anthropic organizations, and only the newer one hosts the workspaces for its Claude garden-design tool. The admin wants those workspaces to use the company's Amazon S3 bucket as customer-owned storage for Enterprise Frontier Safeguards (EFS, in beta).

The first move is to sign in to the Claude Console in the newer organization. The bucket's IAM roles accept only one organization's ID, so the connection has to be made from the organization whose workspaces will use the bucket.

Connecting is done by an Organization Admin. On the **Data retention** page, the admin selects **Organization** at the top and finds **Storage destinations**. **Connect storage** begins the dialog, and **Finish setup** resumes one that was already started. The resulting storage destination is the Console's record of the bucket.